**I'm new to the k12-teacher-skills repo and trying to predict the output. Which files does `render_all.sh` create, and where do the names come from?**

In the `k12-lesson-plan-creation` skill of anthropics/k12-teacher-skills, `scripts/render_all.sh` writes one editable `.docx` for each entry in the `documents[]` array of `lesson.json`. Each file takes its name from that entry's `id`. Examples given by the skill are `lesson_plan.docx`, `student_materials.docx`, `observation_template.docx` and `source_packet.docx`. Besides the Word files, the script writes `.html` files and `lesson.json` as working files. The command is:

```bash
bash scripts/render_all.sh lesson.json "$OUTPUT_DIR"
```